**Q: My target has a close relative that I really don't want the binder hitting, and we already know a fair bit about the biology. Can I tell Binder Gauntlet any of that?**

Yes, Binder Gauntlet has two optional inputs for this. The first is a counter-target: a close homologue that the binder should *not* bind, supplied in the same format as the target. When selectivity matters, candidates are refolded against both.

The second is a few sentences in the prompt on what you already know. The guide suggests telling Claude which surface matters biologically, which epitopes your existing molecules cover, any length or composition limits from your expression system, and the intended format: bare binder, Fc fusion or tracer.